**How do I install the knowledge-work-plugins? Cowork and Claude Code both.**

In Claude Cowork, install the plugins from claude.com/plugins. In Claude Code it takes two steps. Add the anthropics/knowledge-work-plugins marketplace first, then install the specific plugin you want. Here is the sequence with the sales plugin as the example:

```bash
# Add the marketplace first
claude plugin marketplace add anthropics/knowledge-work-plugins

# Then install a specific plugin
claude plugin install sales@knowledge-work-plugins
```

In the install command, `sales` names the plugin and `knowledge-work-plugins` names the marketplace you just added.